**Q: We'd like to automate handling of users' app requests in Zoom Marketplace: reading them, changing their status, pre-approval. What scopes apply?**

The Zoom plugin in Anthropic's knowledge-work-plugins repository maps these Marketplace App endpoints to granular OAuth scopes as follows:

| Endpoint | Scopes |
|---|---|
| Get an app's user requests | `marketplace:read:app_request:admin` |
| Update app's request status | `marketplace:update:app_request:admin` |
| Add app allow requests for users | `marketplace:write:app_request:admin` |
| Update app pre approval setting | `marketplace:write:app_pre_approve:admin` |
| Get a user's app requests | `marketplace:read:list_user_app_requests:admin`, `marketplace:read:list_user_app_requests` |

Reading requests by app and reading them by user call for different scopes. Of the five, only the per-user lookup also lists a form without `:admin`.